Seedance 2.0 Reference-to-Video (R2V) layers a music track under the voiceover by default when a prompt contains quoted speech, according to the QuickDesign skill in anthropics/claude-plugins-community. One added line suppresses it:

```
No music score.
```

The skill advises stopping there rather than enumerating the ambient sounds that should stay, since over-prescribing makes the audio feel scripted.